**Our team runs Claude on Amazon Bedrock and writes Java. Does the SDK cover Claude Managed Agents there, and from which version?**

It does, from version 3.16.0. The Anthropic Java SDK added support for Claude Managed Agents on Amazon Bedrock in that release, dated 2026-12-01, so upgrade to 3.16.0 or later for that combination.

Two other changes shipped alongside it. The release added the `storage_not_ready` error code. It also included a performance improvement in the client: the SDK began deriving the JSON schema of an output class or a tool class only once. If your code describes outputs or tools with Java classes, that improvement applies to it.